**Glossary of in-house mechanisms in the Anthropic Ruby SDK**

New code in anthropic-sdk-ruby is expected to follow the shape of its siblings. The repository's CLAUDE.md names these mechanisms.

**`Runner#read_field`**: The route for reading something that could be a hash or a model.

**`Helpers::Messages.distill_input_schema_models!` and `tool_api_name`**: The helpers for tool serialization and API names.

**`parse_input_schemas!`**: The `unwrap` step that parses structured output. Every new response path must thread through it.

**Lazy `require`**: The pattern for optional gems, as seen in the Vertex client.

**`Util.deep_frozen_copy`**: The way to deep-freeze what is handed to user code. The middleware path uses it for `APIRequest`.

**`dup` on caller input**: Arrays and hashes that a caller passes in are duplicated before storage. In the other direction, callers shouldn't receive references that let them mutate state presented as fixed.

**Frozen constants and lookup tables**: Both are frozen, because immutable things should actually be immutable. A lookup table's admission rule is one of the non-obvious things worth a comment, along with invariants and wire-format reasons. Comments and YARD doc comments that restate code or narrate its history aren't wanted, and over-documenting the obvious is a review finding.

**Param doc wording**: Param docs read "Defaults to `ENV["…"]`, otherwise …" and omit internal mechanics. Prose uses the product names of the public docs, while identifiers, env vars and error strings survive any rebrand unchanged.

**`:mock_sleep` and `:time_now`**: Thread variables that `Kernel#sleep` and `Time.now` honour in tests, so retry paths don't really sleep. A test that can retry runs this in `setup`:

```ruby
Thread.current.thread_variable_set(:mock_sleep, [])
```